**Our Claude apps gateway host has `HTTPS_PROXY` set. I put our `10.0.0.0/8` range in `NO_PROXY` so telemetry would go straight to the internal collector, but it still goes through the proxy. Why?**

CIDR ranges don't match in `NO_PROXY`. With `HTTPS_PROXY` set, the Claude apps gateway sends telemetry exports through that proxy unless the collector is excluded by name.

Add the collector to `NO_PROXY` by hostname, or by a domain with a leading dot such as `.internal.example.com`. This requires Claude Code v2.1.277 or later on the gateway server. An entry without the leading dot matches only that exact name, so `internal.example.com` won't cover `otel-collector.internal.example.com`. Confirm too that the gateway can reach the collector without the proxy.

If you use proxy-only egress, allow the collector in the proxy instead, since any `NO_PROXY` entry keeps proxy-only egress off.